**Task dies on my Linux server whenever I disconnect**

*Claude Desktop, SSH session, shared Linux host. Task stops as soon as the connection drops. I expected it to survive. Cause?*

One thing to check is whether the host ends your processes when your SSH connection closes. A task in a Claude Desktop SSH session can normally continue on the remote machine after you disconnect, but it stops on a machine that does this.

On Linux, the setting to ask about is systemd-logind's `KillUserProcesses`. Ask the machine's administrator whether it is `yes` and whether it applies to your user. If both are true, ask them to exempt your user. A restart of the remote machine also stops the task.